**Blocking tools one by one leaves documents reachable**

Tobias administers desktops for a furniture manufacturer. He blocked several tools on an internal server by name and wants Claude limited to two approved tools, with no browsing of the documents the server offers.

From Claude Desktop 20.24353.0, Claude Desktop on 3P can list and read a managed MCP server's resources, such as documents, in tasks and chats. In the `toolPolicy` of a `managedMcpServers` entry, only `"*"` covers resources, so blocking a tool by its name doesn't block them. Before devices update, Tobias sets `"*"` to `"blocked"` and sets each permitted tool to `"ask"` or `"allow"` by the name the server lists (placeholders here):

```json
"toolPolicy": {
  "*": "blocked",
  "first_tool_name": "allow",
  "second_tool_name": "ask"
}
```

This deny-by-default pattern doesn't work on a marketplace plugin's own server, where the wildcard `"blocked"` outranks an exact `"allow"`.